"Which platform is doing better than last time, and which is doing worse?" The founder of an online pet-food shop has to answer this before deciding where her next ad money goes.

In the Windsor.ai for Paid Media plugin, which Windsor.ai makes for Claude, she can run:

```
/compare-channels
```

The command compares four measures by ad platform: spend, conversions, cost per conversion and ROAS (return on ad spend). It sets the current period against the previous one. Because the results are broken out by platform and cover two periods, she can see how each platform's spend and returns have moved, and how the platforms stand next to one another.